A backend engineer faces a database migration that touches a dozen files. Before any code changes, he wants his assistant to reason through the order of steps and lay out an approach he can read.

Claude Code 0.2.44 offered a way to ask for exactly that in plain words. In Claude Code, Anthropic's agentic coding tool for the terminal, users could ask Claude to make a plan with thinking mode just by saying 'think', 'think harder' or even 'ultrathink'. The engineer only had to include one of those phrases in his message:

```
think harder and make a plan for this migration
```

Later releases touched the same feature: 0.2.102 improved thinking triggering reliability, and 1.0.8 added support for triggering thinking in non-English languages.